**`retries_exhausted` with no return to `running`**

`retries_exhausted` signals that the agent gave up on an error. If the Claude Managed Agents (beta) session, which has dynamic workflow runs, then does not go back to `running` on its own, the client treats the situation as a failed agent turn. It can read each run's result from that run's `workflow_run.status_ended` event, or send a `user.message` so the agent goes on, as in this Python SDK call.

```python
client.beta.sessions.events.send(
    session.id,
    events=[{"type": "user.message", "content": [{"type": "text", "text": "Please continue."}]}],
)
```